A moving company's quote assistant now has a tidy inventory. Its developer has labeled each prompt input by how often it varies: fixed pricing rules, the customer's list of belongings for the session, the newest message, and a per-call ID. The open question is what to do with those labels.

For prompt caching on the Claude API, three steps remain:

1. **Check the order.** The rendered prompt (`tools`, then `system`, then `messages`) must follow the stability order, with stable content physically ahead of volatile content.
2. **Place breakpoints at stability boundaries.** A breakpoint is `"cache_control": {"type": "ephemeral"}` on a block, for example where the pricing rules end.
3. **Audit for silent invalidators.** Look for anything that shifts bytes unnoticed, such as a timestamp, a reordered JSON key or a different tool in the list, since one differing byte invalidates every breakpoint at or after it.